**I spend half my week switching between our bank, our billing and our books. What is the QuickStart plugin supposed to pull into Claude, and what would I get out of it?**

QuickStart's listing in the Claude marketplace names five areas that it brings into Claude: accounting, banking, subscriptions, SaaS metrics and reporting. The listing claims three results. You can understand what is happening in your business, you can get answers from your financial data, and you can take action "without jumping between tools". That last phrase matches the switching you describe. These are the listing's own statements about the plugin, which it sums up as a way to spend less time managing finances and more time building the company.